The macOS Lifecycle Workflow reference of the Zoom plugin, in Anthropic's `knowledge-work-plugins` repository, adds detail to two of its four failure domains for the Zoom Meeting SDK. It ties delegate/controller ordering issues to custom UI mode. For feature-level permission or role mismatch, it names three features where the problem occurs: recording, breakout and webinar.